Where do the tokens go when you write the Helm configuration for a Claude Enterprise MCP tunnel? Not in the file. They live in Kubernetes Secrets, and the configuration refers to those Secrets by name: `tunnel-connect` for the connect token and `tunnel-setup` for the setup token, which is used with the tunnel certificate API (in beta). The file does carry the tunnel's ID and domain.

```yaml
tunnel:
  id: tnl_01...
  domain: abc123.tunnel.anthropic.com
  connectTokenSecret: tunnel-connect
certificates:
  setupTokenSecret: tunnel-setup
```

In `values.yaml`, the keys that make those references are `tunnel.connectTokenSecret` and `certificates.setupTokenSecret`.